**`claude-code-agentcore-role` and `agentCoreRoleName`**

`claude-code-agentcore-role` is the container execution role in Anthropic's archived Long-Horizon Coding Agent Demo, and the CDK value `agentCoreRoleName` must match it exactly. Deploying CDK with the wrong name attaches the IAM policies to the auto-created `AmazonBedrockAgentCoreSDKRuntime-*` role instead. The container then starts but crashes silently, since it cannot access Secrets Manager, SSM or CloudWatch, and zero log entries appear after the initial handler init. The onboarding guide says to always deploy with the target that passes the correct defaults:

```bash
make deploy-infra
```